**Checking a mod command's reply without running real tools**

To confirm that a Claude Code mod counts tool calls correctly, you can fire tool calls that execute nothing. A stub registered for `tool.call` answers them in Claude Code's place after the mod's own `tool.call` hook has seen them, so no shell command executes and no file gets opened. Running the `/tally` command afterward returns the object produced by the mod's `command.run` hook, ready for an assertion. The test kit for this is `claude-code/testing`:

```typescript
import { expect, test } from 'claude-code/testing'

test('/tally reports the tool calls the mod has seen', async ($, on) => {
  // Stub: no tool runs
  on('tool.call', () => ({ result: 'ok' }))
  await $.tool.call({ tool: 'Bash', command: 'ls' })
  await $.tool.call({ tool: 'Read', file_path: 'README.md' })
  const answer = await $.command.run({ command: 'tally', args: '' })
  expect(answer.text).toBe('Claude has made 2 tool calls since this mod loaded')
})
```